An outside process or a bought-in item on a quote may need supplier pricing; the estimator, `quote-build` or `rfq-to-quote` hands it over as inquiry reference, line and operation. A supplier-caused nonconformance flag from `root-cause-capa` can also begin sourcing, provided the flag is approved, and so can a person simply asking directly. In the Claude for Manufacturing plugin, each of these routes triggers the `supplier-quote-request` skill.